**Q: Hi! First time handling this. We reach Claude through a cloud provider, and I'm ordering our ZDR rollout checklist. Should accepting the terms be step one?**

Put a conversation with your Anthropic account team ahead of it. On any cloud platform, contact them before accepting the Platform Zero Data Retention terms, because they might need to set up access first. Acceptance also isn't your signal to start. Until the account team confirms that zero data retention (ZDR) is on for that platform, don't rely on it, and don't move traffic for eligible end customers (your platform's customers who qualify) onto it. If the provider is Amazon Bedrock, add one more possible item after acceptance: you might also have to opt in at AWS.